Ready-made skills for marketing, hiring, fundraising, and donor relations are available to a nonprofit once it has been verified. Anthropic's suggested starting point is for the organization to supply Claude with its own context before putting the skills to work. All of this arrives through the Claude for Nonprofits plugin, which comes installed for each verified nonprofit.